**Q: Am I right that any droplet-based single-cell experiment should be checked for droplets that caught more than one cell, even when nothing looks wrong?**

Yes. That check is doublet detection, and the scverse QC guidelines in the single-cell-rna-qc skill of Anthropic's bio-research plugin describe it as always recommended for droplet-based data. It identifies and removes multiplets, meaning two or more cells captured in one droplet. The guidelines name scDblFinder, scrublet and DoubletFinder as tools for the job. Doublet detection is listed among the advanced QC considerations that the skill's workflow does not include, so it has to be run as a separate step with one of those tools.